Two numbers, 200 lines and 25KB, mark where Claude Code truncates its memory index as of release 2.1.83. The 25KB size limit was the addition in that version, and it applies alongside the 200-line limit without replacing it. The file these limits govern in Anthropic's terminal coding tool is `MEMORY.md`.